Someone can take part in an email thread or a meeting about a deal without being attached to that deal in Salesforce. For this case, the `crm-autopilot` skill in Anthropic's small-business plugin instructs Claude to put the addition to the business owner as a proposal. Attaching the person without saying so is ruled out. In Salesforce terms the deal is an opportunity and the person is a contact, and the object that links the two is `OpportunityContactRole`.